**Troubleshooting: a customer's EFS bucket holds fewer readable records than expected**

*Applies to:* a platform that serves customers with Claude under Enterprise Frontier Safeguards (EFS), where one customer holds their own bucket.

**Symptom 1: the customer sent many requests but finds few Transcripts, or none.** Transcripts are readable copies of prompts and responses. The bucket receives one only when a request leads to a Safety Case, which is the item that the customer's team reviews. A request that produces no Safety Case produces no Transcript in the bucket, so the two counts aren't expected to match the request count.

**Symptom 2: the customer's team can't read some of the stored data.** This is expected for Sealed Safety Data. The platform's prompts and instructions in that customer's traffic are kept in the bucket in encrypted form under that name, and the customer's team can't read them. What the team can open are Transcripts and Safety Cases, and these show part of the same text.

**Symptom 3: a Transcript lacks the system prompt.** On Claude Platform, four things are omitted from Transcripts: the platform's system prompt, tool definitions, MCP server definitions, and output schemas. A Transcript does contain Claude's responses, tool calls together with their results, and user messages, including any text that the platform added to them.

**Warning for the platform's engineers.** None of these limits makes added text secret. A customer who both holds the bucket and sends requests might infer what the platform adds to those requests, even when no Safety Case exists. The system prompt, tool definitions, and tool results are all exposed to that kind of inference, so secrets should stay out of them.